**Briefing for Reviewers of Claude Code Hooks**

Hooks are scripts that Claude Code runs in response to events. This briefing sets out what the hook-development skill in the plugin-dev plugin (anthropics/claude-plugins-official) treats as good and bad practice.

The skill recommends seven habits. Authors should use prompt-based hooks for complex logic, use `${CLAUDE_PLUGIN_ROOT}` (the plugin directory) for portability, validate all inputs in command hooks, quote all bash variables, set appropriate timeouts, return structured JSON output, and test hooks thoroughly.

Six things draw a warning: hardcoded paths, trusting user input without validation, long-running hooks, reliance on hook execution order, unpredictable changes to global state, and logging sensitive information.

Quoting is easy to check line by line. The skill contrasts the two forms and marks the unquoted one as an injection risk:

```bash
# GOOD: Quoted
echo "$file_path"
cd "$CLAUDE_PROJECT_DIR"

# BAD: Unquoted (injection risk)
echo $file_path
cd $CLAUDE_PROJECT_DIR
```

The warning about execution order is tied to how Claude Code runs hooks. According to the skill, all matching hooks run in parallel, their ordering is non-deterministic, and none of them sees another's output. A hook that expects a second hook to finish first, or expects to read its result, goes against the skill's advice to design for independence.

Three reference files come with the skill for reviewers who need more detail. Migration from basic to advanced hooks is covered in `references/migration.md`, advanced use cases and techniques in `references/advanced.md`, and 8+ common hook patterns in `references/patterns.md`.